A pairing evaluation on the Claude Platform compares a two-model setup, such as an executor with an advisor, against two single-model alternatives on your own workload. The first is the same model at lower effort, and the second is the next model down running alone. For an advisor pairing, where a smaller executor consults a frontier model, the result expires: recheck at every model release, because releases move both the capability gap and the price ratio.